**Browsing in a task run from a phone or claude.ai**

Someone working in Claude Cowork from a phone or from claude.ai can still have Claude use a browser, as long as their Claude Desktop app is online. What serves the task in that case is the desktop app's built-in browser, and it is unavailable to web and mobile when the app is not online. Web and mobile access to Cowork covers Pro, Max, and Ultra, Team in beta, and Enterprise once an owner has enabled it.